**When it's time to revoke Anthropic's access to a retired bucket**

Two events clear you to revoke Anthropic's access to an Amazon S3 bucket retired from the Enterprise Frontier Safeguards (EFS) beta: the deletion of its storage destination completes, or your Anthropic account team gives the go-ahead. Until then, preserve both bucket and access. Claude Platform on AWS doesn't allow that deletion once a workspace has used the destination. During the wait after the last workspace lets go of the bucket, the Claude Console's **Storage destinations** list labels it **Draining**.